The current Claude tokenizer was introduced with Claude Opus 4.7. On it, 1M tokens corresponds to roughly 555k words or 2.5M Unicode characters. Models that came before this tokenizer, such as Claude Opus 4.5, fit about 750k words in 1M tokens. Because fewer words fit in the same number of tokens, a given text takes more tokens on the current tokenizer than on those earlier models.